**On-call handoff: replacing an organization webhook's signing secret**

You're inheriting our organization webhook endpoints, the URLs where Anthropic sends events about our Claude API organization. The feature is a beta (header `webhooks-2026-10-07`). Here is what you need for the signing secret replacement on your list.

**Where to work.** Use the Admin API, where endpoints are managed under `/v1/organizations/webhooks`. The Claude Console handles only some event types, so don't assume that it can stand in for the API.

**What to authenticate with.** Replacing a secret sits in the same permission tier as creating, updating, or deleting an endpoint:

| Credential | Can it replace the secret? |
| --- | --- |
| Admin API key | Yes, it can make every endpoint management request |
| Personal or service account key scoped to the organization | Only if the account's organization role is `admin` |
| Access token with the `org:admin` scope, scoped to a non-default workspace | No, and it can't list or get endpoints either |
| Any other `org:admin` token | Only if the account's organization role is `admin` |

**Two traps.** Your account currently has the `developer` role. That lets you list and get endpoints, so a successful read with your personal key doesn't show that you can replace a secret. Ask for the `admin` role or use the Admin API key.

The scope name `org:admin` is the second trap. It isn't sufficient by itself: check which workspace the token is scoped to, and then check the role of the account that it belongs to.